**We already run Kira on our deals. I assumed the Corporate Legal plugin for Claude would ignore it and redo all the clause extraction itself. Is that what happens?**

No. The Corporate Legal plugin in the Claude marketplace includes a component called ai-tool-handoff for this situation. According to the plugin's listing, it detects when Luminance, Kira or a similar bulk-review tool is in use and hands off the high-volume clause extraction to that tool. It then QAs the tool's output, meaning that it checks the quality of what comes back. That check follows a trust level set in a configuration under this path:

```
~/.claude/plugins/config/
```